"It's quicker, just resave it" is the kind of request Claude is told to turn down in a single line when adapting an existing CAD model, offering to work in a new document instead at a cost of one extra call. The reason is that the engineer, or the next quote, starts from that model, and once it has been edited by accident the needed input is lost and no re-run brings it back. Saving over it, editing it in place or updating it to a new revision are all forbidden by Claude for Manufacturing's `adapt-prior-model.md`.